Imagine a Claude Managed Agents session created with a $40.00 cap that has consumed $12.00 of list cost. The cap may drop to $25.00 or rise above $40.00, but it cannot be set to $10.00, because a new cap must exceed the consumed list cost. Over raw HTTP (beta `managed-agents-2026-04-01`), the change is a `budget` body sent with `POST https://api.anthropic.com/v1/sessions/$SESSION_ID`.

```json
{ "budget": { "type": "limit", "max_list_cost": { "amount": "2500", "currency": "USD" } } }
```

The `amount` is a string of cents in USD. Only a session that has a budget can change it, as budgets are added at creation only.